A planner divides what a fund has called by what the client committed and gets 108%. He assumes he made an error and tries to force the numbers to add up.

The `/alts-brief` skill in Anthropic's Claude for Financial Advisors plugin avoids this arithmetic. It tells Claude to report commitment, called and unfunded amounts as three separate figures, without deriving a "% funded" from them or reconciling them against each other. The skill's reason is that they are reported independently, aren't meant to tie, and dividing them can produce a figure over 100%. A paid-in percentage appears in the brief only when a platform reports one itself, and then Claude cites that platform; otherwise it is left out rather than calculated. The same restraint applies when one position has two different value figures: the brief shows one and says which.